`model` means different things depending on where it sits in a Claude API request that includes the advisor tool (beta). At the top level of the request, it selects the executor, the model that does most of the token generation. Inside the advisor tool definition, it selects the advisor, the model consulted for planning. This request excerpt makes Claude Haiku 5.5 the executor and Claude Opus 5.5 the advisor:

```json
{
  "model": "claude-haiku-5-5",
  "tools": [
    {"type": "advisor_20260301", "name": "advisor", "model": "claude-opus-5-5"}
  ]
}
```